A cloud engineer at a shipping company would rather not hand one shared secret to every employee who uses Claude in PowerPoint through the company's Azure resource. He asks whether people can sign in as themselves instead.

The Claude Office add-in supports this as a keyless option for Azure AI Foundry. Each user authenticates with their own Entra identity, so the resource key is never distributed. In place of the API key, the `claude-for-msft-365-install` setup wizard captures `azure_resource_name`, `graph_client_id` (the ID of the organization's own Entra app), and three fixed settings:

```
entra_sso=1
entra_scope=https://cognitiveservices.azure.com/.default
gateway_auth_source=entra
```

Two conditions apply. The Entra app must be configured with the Azure Cognitive Services `user_impersonation` permission, and each user must be granted the **Cognitive Services User** role on the Foundry resource. This path also always needs Azure admin consent on the Cognitive Services permission.